Paragraphs of legal text don't stick for Yusuf, a microscopy core manager who thinks in flowcharts. He has already had Claude read Anthropic's privacy policy in a claude.ai chat and answer his questions about storage and model training, and he has been sketching arrows on a whiteboard to follow it. He can ask Claude for the picture. The Claude Academy course AI Fluency for Scientists (beta) suggests this prompt:

```
Make me a diagram of what happens to something I upload, according to this document.
```

He should send it in the same chat, where Claude has already read the policy. The result is a diagram of where his material goes according to that policy. On a Team or Enterprise plan, the document to use is the agreement covering that plan, which his administrator can identify.